Engineering leaders responsible for the security of their own code are one audience for a free Anthropic workshop on defending with Claude. Security staff are the other, whether engineers, analysts, managers, directors or VPs. The fields Anthropic names are application security, security operations, cloud and infrastructure security, IT, and risk and compliance. The workshop addressed to these people is "Cyber at the Frontier, Level 1."